The underlying `httpx2.Response` of a Claude API call is within reach in the Anthropic Python SDK. Make the call through `.with_raw_response`, and you get an `APIResponse` object; the `httpx2` object sits in its `.http_response` attribute. When the same code moves to the async client, the return type becomes `AsyncAPIResponse`, and each call to `.json()`, `.text()`, `.read()`, or `.parse()` then needs `await` in front of it.

```python
response = client.messages.with_raw_response.create(
    max_tokens=1024,
    messages=[{"role": "user", "content": "Good morning"}],
    model="claude-opus-5-6",
)
print(response.http_response)
```